**Troubleshooting: thinking is still lost after the main fixes**

*Symptom.* Your Claude API integration runs on a preserved-thinking model such as Claude Mythos 5.1, you have fixed the obvious rewrites of earlier turns, and some conversations still lose their earlier `thinking` blocks.

*Check routing first.* If you see `model_binding_mismatch`, the conversation was handed to a model unable to read the thinking it already held. This is a model check, distinct from the check on edited history. The migration report tracks such losses on their own, giving the affected turns and a recommended routing decision.

*Check instructions and tools next.* A re-rendered system prompt, a reminder injected and later stripped, or a tool list that grows when a plugin connects all alter content already sent. Look at mid-conversation system messages and tool changes, which cover `role: "system"` messages, `clear_at`, `tool_addition` and `tool_removal`.

*Accept what has no append-only form.* Some shapes cannot naturally be expressed by only adding content, for example a connector that re-lists its tools when you lack the `inline-tools-2026-09-15` beta. Enter these as "measured and decided", with the measurement, the price of keeping the edit, and the setting picked. Production must never use `"error"` while such an unfixed cause remains.

*Close out the report.* Note the location of the production setting, of the CI replay (one multi-turn capture per traffic class, replayed with `"error"`), and of the alert, which fires on the first `prefix_binding_mismatch` entry per conversation. End with what happens next: a measurement budget to approve, an eval prerequisite to meet, or the statement "no changes recommended".